Priya manages laptops for an architecture firm and has a working script that must fire at the same moment in everyone's Claude sessions. Her first idea is to copy a fresh settings file onto each machine and leave the script in users' home folders.

In Claude Desktop on 3P (third-party), this script belongs in a hook, which runs at a set point in a session, delivered through Claude Code managed settings. Her plan needs three corrections:

1. Write the hook under the `hooks` key of the managed settings.
2. Put the hook's script on the device in a place where users can't change it.
3. Deploy to each device with the procedure "Add a key to Claude Code managed settings".

The third step matters because new managed settings can replace Claude Desktop's policy, including the sandbox, so a casually copied file can change more than hooks.